**New operator can't bill anyone**

*Changed the operator on our Linked billing app. Back end authenticates as the new service account fine. Still can't bill linked customers with it. Operator-only authentication is off. Related?*

Yes, that setting explains it. With operator-only authentication turned off, only customers' own access tokens can bill, so a request made with the new operator service account's own credential can't bill a linked customer. The customer tokens that you held before the change also stop billing shortly after it, and refreshing a working one gets `unauthorized_client` from `auth.claude.com`.

Confirm that the new account is a member of the app's default workspace, then link again each customer whose tokens you use. Linked billing is in beta, so this behavior can change.